A solo developer tunes a Claude-powered chess tutor by hand: change three things, rerun a few favorite cases, trust a hunch. After a week he can't say which edit helped.

The `/claude-api hillclimb` workflow replaces this with a loop whose approach is written in a short paragraph and approved up front. In one example approach, each round goes as follows. A fresh analyzer reads the train traces, meaning the full transcripts of the cases set aside for reading during iteration, and proposes one change. The agent applies that change, reruns the full eval set and posts a status table. The paragraph also caps the rounds, for example "Running 8 rounds max." For the tutor, one change per round against the same full set ties a score movement to a specific edit. The figure of 8 is an example, and the number of rounds is his call.